**The litigation-legal customize skill**

Anthropic's claude-for-legal GitHub repository includes a litigation-legal plugin whose practice profile is first captured by a setup interview, `/litigation-legal:cold-start-interview`. A second skill, `/litigation-legal:customize`, exists for later adjustments. It guides a user through changing a single item in that profile, sparing them both a repeat of the full interview and any hand-editing of YAML. Requests like "change my [thing]", "update my profile", "edit my config" or "customize" are what it is meant for, and its argument is either a section name or a description of the wanted change.

Claude's first instruction is to read two files:

```
~/.claude/plugins/config/claude-for-legal/litigation-legal/CLAUDE.md
~/.claude/plugins/config/claude-for-legal/company-profile.md
```

The first holds the plugin config; the second, one directory level up, is the shared company profile. When the plugin config is missing, or when it still has `[PLACEHOLDER]` values in it, the user gets this message:

> You haven't run setup yet. Run `/litigation-legal:cold-start-interview` first — customize is for adjusting a profile you already have.

With a completed profile in hand, Claude lays it out as a map of ten groups, each with a one-line summary of its present value. The groups are company / who you are, practice role, side, risk calibration, landscape, house style, severity vocabulary map, people, workflow and integrations. Claude then asks:

> What would you like to adjust? Pick a section, or describe the change in your own words.

The edit follows a fixed order. Claude displays the value as it stands, asks for its replacement, explains the downstream consequences, confirms with the user, and only then writes to the config. Changes are handled one at a time, and the whole interview is not asked again.